Kenji wrote a nightly script that reads Terraform state and flags any access group in his startup's Anthropic organization that has no roles. One morning it flagged a group he knew had roles, and the value it had read was blank in an unusual way: `null` rather than an empty list.

The two values mean different things on the `anthropic_rbac_group` resource of the Anthropic Terraform provider (public beta). Its read-only `role_ids` attribute lists the RBAC Role IDs attached to an RBAC Group, a role-based access control group. When `role_ids` is `null`, role data was temporarily unavailable, which says nothing about whether the group has roles. A retry is what distinguishes that case from an empty list.

Kenji's fix is to have the script treat `null` as unknown and read again before reporting, and to flag a group only when the list comes back empty.